Auditing a site, finding where subscribers leave an automation, matching post themes to a brand, building an audience segment, styling a website and writing a post draft are six separate jobs for a publisher on beehiiv, the newsletter, podcast and community platform. Each has its own named item, in that order: audit-website, automation-dropoff, brand-newsletter, build-segment, design-website and draft-post. All six are included in the Beehiiv plugin on the Claude marketplace.